`the run reached its --max-turns limit` is a reason a `claude -p` run or an Agent SDK session gives when it refuses a Claude Code mod's call. Turns started by the mod's prompts, and turns of subagents the mod spawns, count toward `--max-turns` or the Agent SDK's turn limit (subagent turns count toward `--max-turns` from v2.1.304). To allow more turns, start the run with a higher limit. Where that isn't possible, the mod should stop making the refused call. A new prompt from the user or the SDK application resets the turn count, and the run accepts calls again.